Opening only port 443 leaves a cluster short of what Claude Platform MCP tunnels (research preview) require when deployed with the Anthropic Helm chart. TCP 443 covers outbound traffic to `api.anthropic.com`. A second outbound allowance, port 7844 on both UDP and TCP, is also required, and its destination is the tunnel edge.

| Port | Protocol | Destination |
| --- | --- | --- |
| 443 | TCP | `api.anthropic.com` |
| 7844 | TCP and UDP | tunnel edge |